# Troubleshooting plugins code after Anthropic TypeScript SDK 1.21.0

Version 1.21.0 of the Anthropic TypeScript SDK (2026-12-14) added support for plugins and plugin marketplaces outside beta. Several things changed for callers of the beta plugins methods at the same time.

**Requests no longer carry `ce-plugins-2026-09-01`.** This is expected. The beta plugins methods stopped sending that beta header because the API no longer needs it.

**The beta `set` method for installation settings is missing.** The method that writes a plugin's installation setting was renamed to `update`, the name it has outside beta. Change the call site.

**An error type can't be found in the beta namespace.** The error and details types for six codes dropped their Beta prefix and moved out of that namespace:

- `plugin_name_taken`
- `registration_pending`
- `scan_failed`
- `scan_pending`
- `skill_name_taken`
- `unsupported_charset`

Refer to them by their unprefixed names, outside beta.

**Code for an `organization_member` target no longer fits the types.** The target of a plugin installation setting lost that variant in 1.21.0, so the branch that handled it has nothing to match.

**A check on the content scan never fires, and nothing throws.** This is the hardest symptom to notice. `content_scan.reason` became an enum, and its values went from kebab-case (words joined by hyphens) to snake_case (words joined by underscores). For example, `credential-exposure` became `credential_exposure`. A comparison against an old string simply fails to match, without any error, so search the code for hyphenated reasons and rewrite each one.